A setting that someone adjusted by hand on Monday can be back at its earlier value after Tuesday's infrastructure rollout. For a Slack channel or workspace whose Claude Tag settings are under Terraform, that reversal is expected behavior: most, though not all, edits made outside Terraform hold only until Terraform next runs its configuration against Claude Tag. The command that undoes them is `terraform apply`. The Claude Tag API involved is a beta for Claude Enterprise organizations only.